During review of a gym's workout-plan service, a teammate flags a helper function. It streams a plan from the Claude API, and to let callers `await` the result it builds a `new Promise()` around the stream's `.on()` listeners. The teammate asks what happens if the request fails or the member cancels halfway. The author would have to wire up each of those outcomes by hand.

With the TypeScript SDK, `.on()` events should not be wrapped in `new Promise()` for this purpose. The stream's `finalMessage()` method handles all completion, error and abort states internally and yields the complete `Anthropic.Message`:

```typescript
async function makePlan(goal: string) {
  const stream = client.messages.stream({
    model: "claude-opus-5-6",
    max_tokens: 64000,
    messages: [{ role: "user", content: goal }],
  });

  stream.on("text", (text) => process.stdout.write(text));

  return await stream.finalMessage();
}
```

The `.on("text")` listener stays for live display of each new piece of text, while the waiting is left to `finalMessage()`.